**A 1M-token default model at $2/$10 per Mtok**

A native 1M-token context window, priced promotionally at $2/$10 per million tokens through August 31, was what Claude Code users got from the new default model of release 2.1.197. Anyone on an older build had to update to that version before they could use it. The model was Claude Sonnet 5. Its sessions used the mid-conversation system role for harness reminders until Claude Code 2.1.201 ended that practice.